`client.Beta.Organization.Users` is a beta service in the Anthropic Go SDK (anthropic-sdk-go) for managing the users of an organization. It has five methods: `Get`, `Update`, `List`, `Remove` and `SignOut`. Every one of them sends its request under the path `/v1/organizations/users`. The service has no `New` method, so it offers no call for creating a user.

```go
client.Beta.Organization.Users.Get     // GET    /v1/organizations/users/{user_id}
client.Beta.Organization.Users.Update  // POST   /v1/organizations/users/{user_id}
client.Beta.Organization.Users.List    // GET    /v1/organizations/users
client.Beta.Organization.Users.Remove  // DELETE /v1/organizations/users/{user_id}
client.Beta.Organization.Users.SignOut // POST   /v1/organizations/users/{user_id}/sign_out
```